# Troubleshooting: A Skill Triggers Too Rarely or Too Often

This entry applies to skills written for the Agent Skills standard. Begin with the `description` field in the `SKILL.md` frontmatter, since it is the main thing an agent uses when deciding whether to load a skill.

## Symptom: the skill stays unused on tasks it was built for

*Likely cause:* the description is under-specified, which keeps a skill from triggering when it should.

*Fix:* err toward pushy wording. List the contexts where the skill applies explicitly, and include cases in which the user describes a need without naming the domain. A CSV analysis skill might add "even if they don't explicitly mention 'CSV' or 'analysis.'"

## Symptom: the description matches perfectly and the skill is still skipped

*Likely cause:* the task is simple enough for the agent to do alone. Agents typically consult skills only when the work goes beyond their own knowledge or capabilities. "Read this PDF" is a single step that basic tools can handle, so a PDF skill may go unused.

*What to check:* look at tasks that involve specialized knowledge, where good wording can change the outcome. An unfamiliar API, a workflow specific to one domain and an uncommon format are examples.

## Symptom: the skill loads on tasks that need something else

*Likely cause:* the description is over-broad, which makes a skill trigger when it shouldn't.

*How to confirm:* test with near-misses, which are prompts that share keywords or concepts with the skill while needing something different. They are the most valuable should-not-trigger test queries, because they reveal whether a description is precise or merely broad. For a CSV analysis skill, a request to upload CSV rows to a database is one such prompt.